**`anthropic-version` and `anthropic-beta` on Retrieve a Memory Store (Amazon Bedrock)**

`anthropic-version` and `anthropic-beta` are the two optional headers accepted by the beta Amazon Bedrock endpoint `GET /anthropic/v1/memory_stores/{memory_store_id}`, which returns a Managed Agents memory store (a named container for agent memories). The first header is typed as a string. The second is typed as an array of AnthropicBeta values. In curl they can look like this:

```bash
-H 'anthropic-version: 2026-10-21' \
-H 'anthropic-beta: managed-agents-2026-04-01'
```